A moving company's quote bot wraps each request in one `try` block and assumes that a request which returns normally got its second opinion from the stronger model. Some quotes never did.

With the Claude API advisor tool (beta `advisor-tool-2026-03-01`), a failed consultation is reported inside the response. The `advisor_tool_result` block's `content` becomes an error object:

```json
{"type": "advisor_tool_result_error", "error_code": "max_uses_exceeded"}
```

`error_code` has seven values: `overloaded`, `unavailable`, `too_many_requests`, `execution_time_exceeded`, `prompt_too_long`, `model_not_found` and `max_uses_exceeded`. The last one means that the `max_uses` cap on the tool definition, which limits consultations per request, was passed.

A bad model combination is reported differently. When the executor (the request's `model`) and the advisor (the tool's `model`) are not a valid pairing, the request itself fails with `400 invalid_request_error`. The bot needs both checks: request errors for invalid pairings, and the `content` type for failed consultations.